A project coordinator, Hannah, is editing a launch plan in Claude Docs. A line refers to the budget doc by name, inserted earlier with @. She arrows onto it and presses Return, but the budget doc doesn't open.

That reference is a mention, which can point to a doc tab (one of a doc's own tabs) or to another doc. From the text, Return on its own doesn't open a mention. Hannah moves the cursor onto the mention with the arrow keys, which selects it, and then presses Option+Return on a Mac or Alt+Enter on Windows.

The keys differ in a doc she can only view. There, Tab moves between items in the text, including mentions of a doc tab or another doc, and Return (Enter on Windows) on a mention opens it.